**The response has a name but no repository list**

Aiko, a support-tools developer, wants to report which code repositories and domains Claude can reach from her team's Slack channel. She fetched the team's access set and got back a name, a description, and timestamps. No repositories appeared, and she suspects the setup is empty.

The missing list tells her nothing about the setup. She called Get Bundle (`GET /v1/organizations/claude_tag/bundles/{bundle_id}`) in the Claude API's beta organization API. It returns one Claude Tag Bundle, a named set of access that Claude can use in a Slack channel or workspace, but it does not return what the Bundle grants. Four separate endpoints do:

- Get Bundle Plugins returns its Plugins.
- Get Bundle Repositories returns its repositories.
- List Bundle Credentials returns its credentials, without any secret.
- List Bundle Domains returns its domains.

For her report, Aiko calls Get Bundle Repositories and List Bundle Domains.